The `Authorization` header carries the credential in Anthropic's example request for Delete Workspace Member, the Claude API's beta organization endpoint for removing a user from a workspace. Its value is the word `Bearer` followed by the API key, which the example reads from the shell variable `ANTHROPIC_API_KEY`:

```bash
-H "Authorization: Bearer $ANTHROPIC_API_KEY"
```